To tell a teacher what went well in a lesson and what should change, Claude needs a record of the lesson itself. In the scheduled coaching routine, that record is the teacher's TeachFX recording, from which Claude reads what was taught that day. A teacher who wants this daily account of what worked and what to adjust sets it up as a routine in Claude for Teachers.